After each test run of a Claude-powered job-posting writer, the product owner looks at the numbers and decides whether the quality dip was "small enough." The bar moves every time.

In an eval-driven cost-reduction search, the thresholds for the first two adoption gates are written down before anything runs. The quality gate needs a named band around the score of the incumbent, the configuration in use now; the candidate's score on held-out cases must land inside it. The cost gate needs a registered margin, and the candidate must be strictly cheaper beyond it. Cost is measured at a pricing basis stated up front: which price sheet, whether cache-adjusted, promo or standard. One run's reported cost can diverge severalfold across bases. A third gate, that the predicted mechanism appears in the measurements, must pass as well.